**Q: How do I make Claude Sonnet 5.5 answer right away without reasoning first? Is it `thinking: {"type": "disabled"}`?**

Not on this model. Claude Sonnet 5.5 uses the `between_tools` thinking type to respond without thinking up front. These are the relevant arguments for `client.messages.create` in the Python SDK:

```python
thinking={"type": "between_tools"},
output_config={"effort": "medium"},
```

Watch the effort level, the setting that controls how many tokens the model spends. `between_tools` works with `low`, `medium` and `high`. Combine it with `xhigh` or `max` and the request fails with a 400 error. For those two levels, use adaptive thinking, which is the default on Claude Sonnet 5.5 and lets effort influence how often and how deeply the model thinks.